**Q: I've found four OpenTelemetry-related options in the Anthropic Go SDK's `option` package. Which ones go on the client and which one can go on an individual request?**

Three of them configure a client and are passed to `anthropic.NewClient`: `option.WithTracerProvider`, `option.WithOpenTelemetryTracesContentMode` and `option.WithoutOpenTelemetry`. The fourth, `option.WithOpenTelemetryConversationID`, can be given as a request option on a single call such as `client.Messages.New`.

```go
client := anthropic.NewClient(
    option.WithTracerProvider(provider),
    option.WithOpenTelemetryTracesContentMode(option.OpenTelemetryContentModeContent),
)
quietClient := anthropic.NewClient(option.WithoutOpenTelemetry())

message, err := client.Messages.New(ctx, params, option.WithOpenTelemetryConversationID("conv_42"))
```

In this code, `provider` is your OpenTelemetry tracer provider and `params` holds the Messages API request. The first client is traced, `quietClient` has OpenTelemetry turned off, and the ID "conv_42" is attached to that one call.